A developer who cannot use production logs to evaluate a Claude-powered app should look next at bug reports, support tickets and examples of failures. If those are also out of reach, examples the developer writes by hand follow, with codebase-synthesized inputs as the last resort. Production transcripts or logs take priority whenever they are available and acceptable to use. Stopping at the first workable option is how the four-source preference order in the `/claude-api build-eval` workflow operates.